Two features are on a museum developer's list for a new MCP server. One returns the description of an exhibit from its short name. The other books a group visit, which means checking the inputs and applying the museum's booking rules. He is unsure whether both should be built the same way.

The Python guide in Anthropic's mcp-builder skill separates them into resources and tools. Resources are for data access with simple parameters, passed through URI templates such as `file://documents/{name}`. The guide calls them useful for static or semi-static data. Tools are for complex operations with validation and business logic.

Under that rule, the exhibit description is a resource, registered in FastMCP (the MCP Python SDK's high-level server framework) with `@mcp.resource`. The booking is a tool, registered with `@mcp.tool`, with a Pydantic model validating its input.